Protecting the SDK Secret is the reason that tokens for Zoom collaborative browsing should be created on a server. Signing a JSON Web Token (JWT) uses that secret, as this call shows:

```javascript
jwt.sign(payload, SDK_SECRET, { algorithm: 'HS256' })
```

Here `jwt` is the Node.js `jsonwebtoken` library, loaded with `require('jsonwebtoken')`. The call comes from the token server example for the Zoom Cobrowse SDK, found in the get-started guide of the Zoom plugin in Anthropic's knowledge-work-plugins repository.